**Keeping a dev server running while Claude Code works**

A dev server or a watch build runs for a long time, and in Claude Code, Claude does not have to wait on such a process before doing anything else. It can launch the process as a background task and keep going while the process stays up. Claude does this by setting `run_in_background: true` on the Bash tool call that starts the command. When you want to see which background tasks exist, or end one of them, use `/tasks`.